`{target}` in the Claude Enterprise Plugins API path `/v1/organizations/plugins/{plugin_id}/installation_settings/{target}` selects whose setting is meant. It takes the literal `organization` for the plugin's organization-wide setting, or a group's `rbac_group_` ID for that group's setting. Any other value returns `400`. Group IDs are listed by `GET /v1/organizations/rbac_groups`, which uses the `read:rbac_groups` scope. Setting a value for a group that your organization cannot see in that list returns `404`.